The `code` key in the Claude apps gateway's `managed.policies[]` arrived in Claude Code 2.1.296. It holds the same settings as the `cli` key, and those settings are also applied in the Code tab of Claude Desktop. When `code` sits beside the `desktop` key, it turns on Claude Desktop's gateway mode.